**Q: My understanding is that compromising a low-privilege agent can be enough to get a high-privilege agent to act for the attacker. Is that right?**

That is right. Anthropic's "Zero Trust for AI Agents" guide describes it as a confused deputy problem. A compromised low-privilege agent relays valid-looking instructions to a high-privilege agent, and the high-privilege agent executes them without verifying the original user's intent.

The guide notes that trust relationships in multi-agent systems are dynamic and often implicit. It also says the confused deputy problem is amplified when agents routinely coordinate with one another and delegate tasks.